An existing Zoom WebSocket connection may be closed when a new connection is opened for the same event subscription. To avoid disconnects of this kind, a developer should make sure that each subscription has only one active connection. The behavior follows from the single-connection limit per subscription, which the WebSockets "Common Issues" guide documents. That guide ships with the Zoom plugin for Claude, a partner-built plugin in Anthropic's knowledge-work-plugins GitHub repository.